Tomasz drives long-haul freight and has a rare week off. He wants to surprise his wife with a city break: getting there, a place to sleep, something to do by day, a show one night and a good dinner. Before adding anything to Claude, he wants to know whether one travel add-on can look up all five.

The AUTONOMAD plugin in the Claude marketplace lists five search tools, and their names line up with his list:

- `search_flights` for getting there
- `search_hotels` for the room
- `search_activities` for the daytime
- `search_events` for the show
- `search_dining` for dinner

According to AUTONOMAD, Tomasz starts by telling Claude the trip he wants. The listing's promise of booking together in one payment names flights, hotels and tours, while events and dining appear among the search tools.